`cma-server.session` links a sandbox container to its session in the development Compose stack of self-hosted Claude Managed Agents: the label's value is the session's ID. This command prints that ID for each sandbox container:

```bash
docker ps --filter label=cma-server.sandbox --format '{{.Label "cma-server.session"}}'
```

A session that is still waiting for a worker, the part of the stack that runs a session's container, has no container yet. Its ID therefore does not show up in the output.